A security engineer's Java service posts an alert whenever a scan flags a Claude plugin for exposing a credential. The alerts have gone quiet, and the logs show no exception at all. The service decides whether to alert by comparing a value with the string `credential-exposure`.

The plugins change in Anthropic Java SDK 3.22.0, released 2026-12-14, explains the silence. In that release `content_scan.reason` became an enum, a fixed set of named values, and the values changed from kebab-case (words joined by hyphens) to snake_case (words joined by underscores). `credential-exposure` became `credential_exposure`. Code that compares the old strings stops matching, with no error.

She searches the service for every comparison against `content_scan.reason` and updates each hyphenated value to its underscore form, because no error will point out the ones that she misses.